**CSV export into Claude: print it to PDF first?**

No conversion is needed. Plain text files such as .txt, .csv, and .md can be used directly in a `document` content block of the Messages API. Upload the file to the Files API with the MIME type `text/plain`, then point the block at the uploaded file's `file_id`. The upload in the Python SDK:

```python
client = anthropic.Anthropic()

with open("/path/to/sales.csv", "rb") as f:
    file_upload = client.files.upload(file=("sales.csv", f, "text/plain"))
```

Note that the CSV is uploaded as `text/plain` too. The original .xlsx workbook is a different case: as a binary format, it isn't supported in `document` blocks and must become text or PDF first.